A 17% cut in time and a 20% cut in cost on the typical DRACO research task, for 1.6 points of score, is what a Claude Opus 5.5 lead agent with optional same-model helpers got from being told that time matters and shown a clock of elapsed seconds. Its starting point was already quick: about half the time of a single agent, at a score 3.3 points below it. Anthropic ran this at `medium` effort on the Claude API and calls it the team configuration.